Two co-founders share a complaint. On her iPhone, Mei gets Claude Code alerts hours late in a bundle, or never during work hours. On his Android phone, Arjun gets them long after the task finished.

Both have push notifications for Claude Code Remote Control set up, and the phones' operating systems are the place to look. On iOS, Focus modes and notification summaries can suppress or delay pushes, so Mei checks **Settings > Notifications > Claude**. On Android, aggressive battery optimization can delay delivery, so Arjun exempts the Claude app from battery optimization in system settings.

If `/config` in the terminal shows **No mobile registered**, the cause is different: opening the Claude app on the phone lets it refresh its push token.